A data engineer connected Claude Desktop to a small tool running on her own machine. After moving to a new laptop with a zip file, she sees the tool listed, but it fails to work.

An export from Claude Desktop on third-party (3P) moves the local MCP servers that a user added, if the organization allows them. It leaves the values of their environment variables empty. Until she enters them, a server might not work, or might run without a limit set in a variable.

She goes to **Settings > Developer** and clicks **Edit config** to find the config file, then quits Claude Desktop, because the open app can overwrite her changes. She enters the values, which are in the same file on the old device, saves, and reopens the app. The server's program doesn't move either, so she installs it at the same path or changes the path.